**Q: Does the Anthropic Python SDK use semantic versioning? Can I assume any minor upgrade is safe?**

Mostly, but not completely. The `anthropic` package generally follows Semantic Versioning (SemVer), the convention in which version numbers read major.minor.patch and breaking changes come with a new major number. The SDK makes exceptions, so certain backward-incompatible changes may ship in a minor version. There are three kinds:

1. Changes that affect only static types and leave runtime behavior intact.
2. Changes to library internals that are technically public but not intended or documented for external use.
3. Changes that aren't expected to impact the vast majority of users in practice.

A minor upgrade of the Python SDK is therefore not guaranteed to be fully backward compatible.